`tool_choice` is the Claude API parameter that controls whether and which tool Claude calls, including forcing a call with type `tool` or `any` on models that accept it. Its spelling changes in some of the SDKs. The Java and PHP SDKs call it `toolChoice`, with a lowercase first letter. The C# and Go SDKs call it `ToolChoice`, capitalized. The Python SDK uses `tool_choice`.